**Deleting a vault credential on Google Cloud (Anthropic managed)**

*Hi! Our team reaches Claude through Google Cloud, the Anthropic managed option, and I've been asked to remove a credential from a vault. How do I authenticate, and where does the request go?*

Send it to `claude.googleapis.com` and use a gcloud access token as the bearer token. This is the request for the beta Delete a Credential endpoint:

```bash
curl https://claude.googleapis.com/v1/projects/$ANTHROPIC_GOOGLE_CLOUD_PROJECT/locations/global/workspaces/$ANTHROPIC_GOOGLE_CLOUD_WORKSPACE_ID/invoke/v1/vaults/$VAULT_ID/credentials/$CREDENTIAL_ID \
    -X DELETE \
    -H 'anthropic-version: 2026-10-21' \
    -H 'anthropic-beta: managed-agents-2026-04-01' \
    -H "Authorization: Bearer $(gcloud auth application-default print-access-token)"
```

The command `gcloud auth application-default print-access-token` supplies the token inline. Your project and workspace ID appear in the URL, and the vault and credential path follows `/invoke`.